**Q: I'm new to the Claude for Manufacturing plugin. When morning-plant-pulse produces its short Operations page, Claude composes the HTML itself, right?**

No. The page comes from a script, `scripts/render_short.py`, in the morning-plant-pulse skill. The script renders the page from the compute engine's output in the same run. The reference file that describes the page, `reference/short-page.md`, is loaded at step 3.4 of the skill, and its instruction to Claude is explicit: "you run it and report it, you do not write it." Claude's assigned job is therefore to execute the renderer and report the result. The output is one HTML file per production day, named `operations-short-<site>-<day>.html`.